**Testing an application across varied situations with a prompt template**

To check that an application responds appropriately in a variety of situations, a developer can run one prompt template with many different inputs. Anthropic's example is content moderation: upload a content policy along with a range of chat transcripts, then observe how Claude behaves. The inputs fill the template's variables, which are fields for custom data written like `{{CODE}}` or `{{LANGUAGE}}`. That format is handlebars notation, and it is what the prompt generator in the Anthropic Console, announced on May 20, 2024, uses for variables.